**"The response above may be incomplete" from a Claude Code subagent**

This notice marks a streaming response that broke off while in progress. For a subagent, it is not the first reaction to a cut-off that left text but no tool calls. Claude Code prompts the subagent to continue instead, and it does so whether the session is interactive or non-interactive. The notice becomes the subagent's last message only when those continuations are used up. Before v2.1.257, a subagent showed the notice as soon as the first cut-off happened.